List Session Thread Events, the beta Managed Agents endpoint, is reached on Claude Platform on AWS through a regional host. The curl request is signed with the `--aws-sigv4` option and AWS credentials, and it names a workspace in a header:

```bash
curl https://aws-external-anthropic.$AWS_REGION.api.aws/v1/sessions/$SESSION_ID/threads/$THREAD_ID/events \
    -H 'anthropic-version: 2026-10-21' \
    -H 'anthropic-beta: managed-agents-2026-04-01' \
    --aws-sigv4 "aws:amz:$AWS_REGION:aws-external-anthropic" \
    --user "$AWS_ACCESS_KEY_ID:$AWS_SECRET_ACCESS_KEY" \
    -H "x-amz-security-token: $AWS_SESSION_TOKEN" \
    -H "anthropic-workspace-id: $ANTHROPIC_AWS_WORKSPACE_ID"
```

The call returns the events of the thread named in the path.